**A request about every second on a quiet night**

Network graphs at a karaoke-booking app show the self-hosted Go process for Claude Managed Agents (beta) making a request roughly once a second at 4 a.m., when no sessions are arriving. The developer suspects a reconnect bug.

The pattern matches the work poller's normal behavior. This helper (`environments.NewWorkPoller()` in Go) polls the work queue and hands over each claimed session. A single poll waits at most 999 milliseconds for work before returning, and the helper then polls again automatically.

The wait is set by `BlockMs` (Python: `block_ms`; TypeScript: `blockMs`). It must be from 1 to 999 and defaults to a 999 ms long-poll, so the app is already at the longest wait. For a non-blocking check, pass `param.Null[int64]()` in Go, `None` in Python or `null` in TypeScript.